The Google Drive connector lets Claude read these file types from a user's Drive:

- Google Docs, Google Sheets, and Google Slides
- PDF
- Word, Excel, and PowerPoint files
- OpenDocument text, spreadsheet, and presentation files
- PNG and JPEG images

The connector has to be turned on in the conversation for Claude to read files this way. For a very large file, the content Claude receives can be incomplete, and that applies to every type on the list.